The primary owner in claude.ai is the role that enables the Compliance API for a Claude Enterprise organization, using the API settings page (**API** under **Organization settings**). Enrollment of the parent organization in Centralized Management moves the task to a parent organization owner, who uses `admin.claude.com/api-keys`. Enablement starts activity recording. For Claude Enterprise organizations it also starts transcript capture for local sessions, meaning sessions on users' machines.